**Q: I've designed antibodies for years but helical miniproteins are new to me. Which developability problems should I expect to keep seeing?**

Anthropic's Binder Gauntlet back-tests page (binder-gauntlet/backtests.md in the anthropics/life-sciences repository) names three that recur in helical de novo binder panels. The first is having no Trp or Tyr, in which case routine concentration measurement by absorbance at 280 nm does not work. The second is labile Asn/Asp motifs (Asn-Gly, Asn-Ser, Asp-Gly, Asp-Ser) in the binding interface, a modification risk that touches binding. The third is alanine-heavy stretches that read as hydrophobic on sequence scales: the Kyte–Doolittle scale counts alanine as hydrophobic, while the page's surface measures do not, so a design can look hydrophobic by sequence and still sit inside the reference range for hydrophobic surface.